Prompt injection is a risk that the Anthropic Computer Use Demo README warns about for Claude in general, without singling out a model version. According to the README, "In some circumstances, Claude will follow commands found in content even if it conflicts with the user's instructions." Instructions on webpages or contained in images, for example, may override user instructions or cause mistakes. The README suggests taking precautions to isolate Claude from sensitive data and actions.